**Mid-session policy and persona changes with `role: "system"`**

A `role: "system"` message placed inside `messages`, known as a mid-conversation system message, lets a long agentic session on the Claude Messages API take on a new policy or persona. After dozens of cached turns, writing the same text into the top-level `system` field would force the entire history to be reprocessed. The appended message avoids that, because the turns before it stay cached. Models that support it include `claude-opus-5-6` and `claude-fable-5-2`.

```json
{"role": "system", "content": "From now on, write all SQL as parameterized queries."}
```